**Looking for a fragment that isn't there**

A price-monitoring product uses server tools, which the Claude API executes on its side. When a reply stops with `pause_turn`, the developer's code hunts for a half-finished block to repair and tries to work out which calls it should perform itself.

Neither step is needed on a request that enables Resumable Messages, the beta feature behind the `resumption-2026-10-08` header. A `pause_turn` response has `stop_details.resumption` and contains no incomplete block. The app resumes the turn with the response's resumption token, and the API then runs each server tool call that has no result yet, apart from skipped calls.

Two checks remain for the app. A response without a token follows the separate no-token handling. If any response of the turn returned a `container` object, the latest container ID goes on each resuming request.